Marek administers Claude Code for a logistics firm that reaches Claude through Claude Platform on AWS. After an update he sees a new slash command and asks two things: has something started running without anyone choosing it, and can he switch it off?

The command is `/advisor`, which Claude Code 2.1.300 added on Claude Platform on AWS. Nothing starts automatically. No advisor runs until the user picks one, and there are three ways to pick: the `/advisor` command, `advisorModel`, or the `--advisor` flag.

To turn the feature off, Marek sets an environment variable:

```bash
CLAUDE_CODE_DISABLE_ADVISOR_TOOL=1
```

Developers who want an advisor make their choice through one of the three routes, and those who never choose one have no advisor running.